**After removing the Claude Code extension, I still see claudeCode entries in my VS Code configuration. Best way to clean them out?**

Those are the extension's `claudeCode.*` settings, which live in your VS Code user settings and survive an uninstall of the Claude Code VS Code extension. Remove them by hand: open the Command Palette with `Cmd+Shift+P` on Mac or `Ctrl+Shift+P` on Windows and Linux, run **Preferences: Open User Settings (JSON)**, and delete the `claudeCode.*` lines. Claude Code's own `~/.claude/settings.json` is a separate file that also stays behind, and the CLI reads it too.